**Q: Our storefront assistant has been live for a year. I'd like to borrow ideas from Claude for commerce without a full rewrite. Is selective adoption possible?**

It is, through `/review-commerce-agent`. That command is part of the Claude Code plugin shipped with Claude for commerce, the open-source blueprint for shopping and merchant agents, and it is meant for an agent that you already run. It works in three stages. First it maps your agent. Next it compares that agent with the reference implementation, which the plugin reads from your clone of the repository. Last, it converts the parts that you pick, so the scope of the conversion is your decision. Plugin installation steps are in the README at github.com/anthropics/commerce-agents.